**Q: So much of Claude's admin tooling seems split between Console and Enterprise. Does anything apply to both?**

Yes. Two examples are the admin credential and cost reporting.

Admin API keys and tokens are the credential a program uses to manage an organization from code, and they serve either kind: a Claude Console organization (for building with the Claude API) or a Claude Enterprise organization (for using Claude apps such as claude.ai). The key itself comes in a form for each, a Console Admin API key or an Enterprise Admin API key.

The Usage and Cost Analytics API likewise reports token usage and cost for either kind of organization. If your company has one of each, the same API is the place to go for both sets of numbers.